`compliance_api_in_use` is an `error_code` that the Claude API's beta Update Compliance Settings endpoint (`POST /v1/organizations/compliance_settings`) can return with HTTP status 400. It applies to a request with `state` set to `disabled` that would turn the Compliance API off, and it can occur if the organization has a feature that requires the Compliance API. The error message says which feature is involved.